**Q: Our skill has a style rule that's just a code sample with `items[0]` in it. We're about to include the skill in `REVIEW.md` for Claude Code's Code Review. Is the sample enough?**

Keep the sample, but spell the rule out in words as well. Code Review, which reviews pull requests, changes some characters in an included `SKILL.md`: backticks, square brackets, pipes, `@` mentions, and text such as `List<String>` reach the review in altered form. Your `items[0]` arrives as items(0), so the brackets that the rule depends on are gone.

Add a plain sentence beside the sample:

```markdown
Use `items[0]`. In words: put the index in square brackets after the name.
```

The skill is included only when Code Review reads `REVIEW.md` from a protected branch.